Anthropic's repository-task cap benchmark recorded cost per attempt at two output caps, meaning per-turn token limits. Claude Opus 5.5 cost $3 USD at 16,384 tokens and $4 USD at 64,000, at list prices. Claude Fable 5.2, also at list prices, cost $6 USD and $19 USD. Claude Fable 5.1 cost $8 USD and $13 USD, priced as a customer is billed.